**In claude-for-legal, is the list of options at the end of a policy diff always the same fixed menu?**

No, the menu is meant to be adapted. The policy-diff skill in the regulatory-legal plugin of Anthropic's claude-for-legal repository ends its output with a next-steps decision tree, and that tree has five default branches:

1. Draft the X
2. Escalate
3. Get more facts
4. Watch and wait
5. Something else

The skill describes these five as "a starting point, not a lock-in." It tells Claude to customize the options to the diff it has just produced, so the choices offered should reflect that particular comparison of a regulation against your policies. The lawyer then picks among them.